A developer building a study assistant in Java has a course textbook as a PDF on disk. Students will ask Claude about it all semester, and he would like to hand the book over once and keep a short handle for it.

The Claude Files API fits: it accepts an upload and gives back an ID for the file. In the Anthropic Java SDK, version 2.56.0 or later and with no beta header, the call looks like this:

```java
import com.anthropic.models.files.FileMetadata;
import com.anthropic.models.files.FileUploadParams;
import java.nio.file.Paths;

FileMetadata meta = client.files().upload(
    FileUploadParams.builder()
        .file(Paths.get("/path/to/doc.pdf"))
        .build());
```

`FileUploadParams` describes what to upload, and `upload` returns a `FileMetadata` object. Its `id()` method gives the file's ID, so `meta.id()` is the handle he stores beside the course record and later uses to reference the textbook from a message.